Putting an empty, effort-setting system message in front of a text instruction does not unlock a position that the text could not occupy alone. On the Claude Messages API, the empty message may come first in `messages`, yet pairing it there with a `role: "system"` entry holding text makes the pair invalid. The reason applies on every model that supports mid-conversation system messages: consecutive `system` messages are judged together, and one content-carrying member brings the content placement rules onto the entire group.